Reading a design's sequence, a formulation scientist spots several asparagines and aspartates and asks which neighbouring residues should worry him most. The developability checks reference of Binder Gauntlet, Anthropic's skill for designing and checking de novo miniprotein binders, lists the motifs. For Asn deamidation they are N-G, N-S, N-T, N-N and N-H, ranked NG ≫ NS > NT/NN, and it notes that flexible, exposed loops deamidate fastest. For Asp isomerisation, which forms iso-Asp, they are D-G (highest), D-S, D-T and D-D, judged with the same exposure logic. The method is to find motifs by sequence regex and then keep the exposed ones. One caveat affects his reading of the output: the skill's bundled script counts only the two commonest Asp motifs, D-G and D-S, so D-T and D-D are not in its count.